**Pasted a key where an ID was expected?**

An administrator of self-hosted Claude Managed Agents who supplied an environment key instead of an ID to the admin command may have left that key in the server log. Installing a newer release doesn't cancel it; only replacing the key does. There's no need to wait for the upgrade. If this happened with `cma-server-admin`, scan the logs for values that begin with `sk-ant-oat01-` and replace every environment key that turns up.